**Schema property names, `enum`, `const`, and `pattern` under HIPAA**

Property names, `enum` values, `const` values, and `pattern` regular expressions are parts of the JSON schema that a request sends to Claude structured outputs, the feature that makes responses follow a schema. None of these four may contain protected health information (PHI). The feature itself is HIPAA eligible, but the HIPAA safeguards cover message content, meaning prompts and responses. A schema should therefore describe the shape of the data, and any PHI should travel only in the prompt or come back in Claude's response.